Semantic search, in a retrieval-augmented generation (RAG) pipeline, finds conceptually related content by using embeddings. Its focus is meaning rather than exact text matches, so it doesn't always return the best results when used alone. The Claude Academy course "Claude with Amazon Bedrock" points out that some questions need exact keyword matches, and semantic search might miss those. The course's remedy is to combine semantic search with lexical search using the BM25 algorithm.